A company sells a Claude-based meeting-notes product to many businesses, and one of its engineers is creating a bucket meant for just one of them. She wants the bucket's roles to answer only for that client.

The `user_profile_id` variable handles this in the Terraform setup file for an Enterprise Frontier Safeguards (EFS) customer-held bucket on Claude Platform. It defaults to empty, and otherwise holds the customer's user profile ID, which begins with `uprof_`. When a bucket serves one customer of a company that offers Claude to its own customers, the value goes on every apply, unless the copy already has it written in:

```bash
-var "user_profile_id=uprof_011CZkZCu8hGbp5mYRQgUmz9"
```

With the ID set, the roles accept only Anthropic's calls for that customer. Left empty, they accept calls made for the entire organization in `organization_id`, and that can include the company's other customers.